**Go constant for "Claude wants to call a tool"?**

*Writing my own loop. What do I compare `resp.StopReason` against?*

Compare it with `anthropic.StopReasonToolUse`. In the Anthropic Go SDK, that is the `StopReason` constant a manual tool loop on the Claude API checks to decide whether to keep going. When the response stopped for tool use, run the tools and send the results back. Otherwise, exit:

```go
if resp.StopReason != anthropic.StopReasonToolUse {
    break
}
```

Run tools only on this stop reason, since any other stop can cut a tool call off. One case needs handling ahead of the check: `anthropic.StopReasonPauseTurn` means that a server-side tool hit its iteration limit, and the loop should send the request again to continue instead of breaking.